The review-reputation skill's example report, in Anthropic's small-business plugin, singles out one pattern as "the clearest churn signal in the data": a customer who told the business what was wrong and then stopped buying. In the Okonkwo Mechanical sample, that customer is Dana R., who left a one-star Google review on Jul 12 and whose gap between jobs has stretched from a normal 3 months to 7 months. The report puts her first regardless of value.